Background commands, subagents and Monitor watches can hold a `claude -p` run open, but one category of background work never does in this non-interactive mode of Claude Code. A job on a remote server keeps going after the run ends and can be followed again by resuming the session, though not through a one-shot `claude -p "<prompt>"` run. A call moved by automatic backgrounding loses its result. These two cases are MCP tasks and backgrounded MCP calls.